A team that has finished learning Claude Tag may want a concrete way to see which working habits it has actually adopted with Claude. Going through one channel and examining each habit in turn answers that question. The tool for this is the checklist in the habit-review lesson of Claude Academy's "Introduction to Claude Tag" course, which is intended for use after the course and covers both your own practice and your team's.